**Fresh objects keep showing up under `slab/`, so my new workspace's storage is live, right?**

*Staging has written to this bucket for a while, and today I pointed another workspace at it.*

You can't conclude that. With Enterprise Frontier Safeguards (EFS), in beta on Claude Platform, new objects under `slab/` or `safeguards-data/slab/` normally signal that the bucket chosen under **Sealed Safety Data storage** has taken effect. When another workspace already sends data to the same bucket, as your staging workspace does, new objects don't show that this change took effect. Ask your Anthropic account team before you send real traffic to the new workspace. Until then, limit it to test requests with no sensitive data.